Platform matters when a team plans its rollout of Enterprise Frontier Safeguards (EFS), which is a beta offering on Amazon Bedrock and is configured through AWS. One item to review ahead of time applies to teams that also want the Cyber Verification Program: they should look up what that program needs on Amazon Bedrock before they start using it.